**What does the Claude Enterprise security center actually show for each setting?**

Up to three things appear for each control, meaning each individual security setting. The first is the control's current value in the organization. The second is the recommended value, which is shown only where Anthropic has a recommendation, so a control may have none. The third is a link to the setting itself, which is where the value can be changed. The security center is a page in Organization settings, in beta for Claude Enterprise as of November 5, 2026, covering chat, Cowork, and Claude Code.